Assessing what a study intervention does requires particular measurements or observations. These should be ranked by priority and matched to both the study's objectives and the hypotheses under test. Section 3, Objectives and Endpoints, of `FDA-Clinical-Protocol-Template.md`, an asset of the clinical-trial-protocol skill in the anthropics/healthcare repository, names each such measurement or observation of the study variable's effect a study endpoint.